Must you loosen a `Strict` session cookie to offer a Claude login? No. The only cookie that has to show up on the redirect from `auth.claude.com` is the one tying the browser to its three random sign-in values (`state`, `nonce` and the code verifier), and it may be a dedicated cookie. Give that cookie `SameSite=Lax` and leave the main one as it is. The requirement belongs to Step 1 of Sign in with Claude, a Claude Platform feature in beta.